An invoicing tool for freelancers is midway through a rebrand. The site will move to a new hostname next month, and a second login callback address is planned. Its developer wonders whether to publish the tool's Sign in with Claude app now and fix those details later.

Settling them first is the better order. For Sign in with Claude, which is in beta, the homepage's hostname should be final before publishing, and every redirect URI the product needs should already be registered. A redirect URI is the address the browser returns to after sign-in. Changes made once the app is live can start a new review and limit who can sign in, and a redirect URI added at that point must be on a proven domain. So he sets the new homepage and adds the second URI on the app's **Settings** tab in the Claude Console before submitting.